**First-time Sign in with Claude user: do I just create an account?**

*The ID token has a `sub` I've never seen before. Insert a new row and move on?*

Look for an existing account first. An unfamiliar `sub` (the ID token claim that identifies the person to your app) may belong to someone who already has an account with you. Check whether any account has the same email address, so that they don't end up with two. Your app needs the `email` scope for this check.

When no account has the address, show your privacy policy and your own terms, and then create the account. When one does, the token's `email_verified` claim determines whether the user must log in to it first.

Save the `sub` on the new or existing account, then start your own session. This flow is part of the Sign in with Claude beta.